**How do I express "null budget" for a scheduled deployment in Go, Java, PHP or Rust?**

Removing the per-run spending cap from a Claude Managed Agents scheduled deployment (beta) means sending `"budget": null`, and these four SDKs each have their own way to write it:

- Go: `Budget: param.NullStruct[anthropic.BetaManagedAgentsBudgetLimitParam]()`
- Java: `.budget(Optional.empty())`
- PHP: `requestOptions: ['extraBodyParams' => ['budget' => null]]`
- Rust: `.budget(Nullable::Null)`

PHP is the unusual one, since the null travels through `extraBodyParams` inside `requestOptions`. Whichever language you use, the change covers runs started afterward, while a session in progress keeps its original cap. A deployment can be given a budget again later, which a session cannot.